Gadget Flow is a plugin listed in the Claude marketplace on claude.com, where it can be added to Claude. Its listing says that it finds gadgets and gifts "for anyone on any budget." The listing also describes filtering by category, brand or use case, comparing top picks side by side, sharing those picks, and reading the latest from the Gadget Flow blog.